# Worked example: how Pluto assigns Claude Enterprise surfaces

Pluto is the example organization that Claude Academy uses to illustrate a Claude Enterprise rollout. Its objective is broad daily use, and its constraint is no security escalation from Payments & Trust. Those two statements determine how it grants surfaces, the places where members use Claude.

**Step 1: general-purpose surfaces.** Every group gets Claude chat and Claude Cowork, because broad daily use is the goal.

**Step 2: the specialized surface.** Claude Code goes to Engineering and Platform, whose daily work is writing code. Steps 1 and 2 have the shape of "broad first, specialized where needed": general-purpose surfaces for all groups, and specialized ones only where the work calls for them. That approach fits when the objective gives no reason to hold a surface back and only some groups need the specialized surfaces.

**Step 3: the grant that waits.** Payments-eng does not get Claude Code until Pluto's visibility reporting is in place. Waiting protects the constraint. The logic resembles the "phased in behind a review" approach, which applies when a constraint, the second half of a rollout objective, makes a group wait for a surface until a review clears. The grant arrives afterward, and the constraint holds in the meantime.

**Step 4: everything else.** The remaining surfaces phase in group by group as the work calls for them.

At each step the test is what a group needs and will use. A surface being covered by the contract is not enough to justify a grant.